A drag-and-drop survey builder stores every form as a JSON Schema, some of them full of rarely used keywords. The team would like Claude to fill in draft responses for testing by calling a function whose arguments are guaranteed to match the form, and they hope to paste the schemas in unchanged.

Strict tool use on the Claude API is the right feature, and the format is familiar: a strict tool's `input_schema` is written in standard JSON Schema. The catch is coverage. Strict tools support a subset of JSON Schema, with some limitations, so a schema that is valid elsewhere isn't automatically usable here.

The team should compare each form's schema with Anthropic's JSON Schema limitations, simplify whatever falls outside the subset, and set `"strict": true` on the tool. On a supported model such as claude-opus-5-6, inputs then follow the schema when the stop reason is `tool_use`.